**The plugin-settings skill**

`plugin-settings` is a skill, at version 0.1.0, in the plugin-dev toolkit for developing Claude Code plugins. The toolkit lives in Anthropic's GitHub repository anthropics/claude-plugins-official and contains seven skills in total. This one documents the `.claude/plugin-name.local.md` pattern, in which a plugin keeps its configuration in one file that combines YAML frontmatter with markdown content. The skill's own file is `plugins/plugin-dev/skills/plugin-settings/SKILL.md`.